The Quartr plugin, a company research plugin in the Claude marketplace, lists five tools for documents and transcripts. Four have documents in their names: `list_documents`, `read_document`, `search_documents` and `get_document_summary`. The fifth, `read_live_transcript`, is named for live transcripts. Quartr's listing says that its content includes filings, reports, slide presentations and transcripts with speaker identification.